**Sign-in code expired while logging in to Claude for Government**

*Q: So I started signing in to Claude for Government from Claude Desktop, got pulled into a hallway conversation, came back, and the browser told me the code had expired. Did I mess up my account? Do I need to file a ticket with IT?*

A: You most likely just ran out of time. Claude Desktop stops waiting for the sign-in after about five minutes. Past that point, the sign-in times out or the browser reports that the code expired. Go back to Claude Desktop and start the sign-in again. The app issues a fresh code, and you can finish in the browser within that window of roughly five minutes.